Roughly double the saving came with more than double the drop in passes in Anthropic's October 2026 coding measurement on Claude Managed Agents. The milder option, Claude Haiku 5.5 subagents under Claude Opus 5.5 at `medium`, took 30% off with no added prompt (3.3 points fewer passed) or 32% with a delegation prompt (4.2 fewer). The steeper one, 62% less cost for 9.1 points fewer (95% interval 5.0 to 13.3), was Claude Opus 5.5 alone at `low` effort, a comparison Anthropic added once the runs were done. Every difference is task-paired within a run, with intervals bootstrapped over 134 tasks.